Customers of an online furniture store ask its Claude support chatbot how to assemble a wardrobe. The answers are long, and shoppers stare at a spinner until the whole reply is ready. Some close the chat before anything appears.

Streaming fits this problem. With streaming, a user gets the answer progressively, piece by piece, instead of waiting until Claude has generated the complete response. What shrinks is the perceived response time, and for potentially lengthy replies this can raise both engagement and satisfaction.

To add it, the developer requests responses through the Anthropic Streaming API, prepares the store's front end to accept incoming chunks of text, and shows each chunk on arrival. The shopper can start reading the first assembly steps while the later ones are still being written.